A malformed index and an uncovered index fail differently when you request an inclusion proof from the beta Access Transparency log through the Compliance API. Consider `leaf_index=-3`, or a call to `GET /v1/compliance/transparency_log/inclusion` with no `leaf_index` at all: anything other than a non-negative integer is answered with `400`. Now consider a valid integer for a position that the newest published checkpoint, the log's signed statement of its contents, does not cover. That request is answered with `404`.